**`Text`, `Thinking`, `Fallback` and the other non-tool variants (C# `BetaContentBlock`)**

`Text`, `Thinking`, `RedactedThinking`, `ContainerUpload`, `Compaction` and `Fallback` are the six variants of `BetaContentBlock` that fall outside its tool and MCP groups. `BetaContentBlock` is the union type for content blocks in a beta Claude API response in the Anthropic C# SDK, and each variant has a matching `TryPick*` method. Together with the tool and MCP variants, these six bring the total to 18.

```csharp
// The Compaction variant
if (block.TryPickCompaction(out BetaCompactionBlock? compaction)) { }
```